`MockTelecom`, defined in `api/mock_telecom.py` of the telecom example in Anthropic's anthropics/commerce-agents repository, is the `StorefrontBackend` over the demo's fixtures. Beyond that role, it supplies two things. `get_account_context` gives the account context that the agent reads every turn, covering upgrade eligibility, trade-in and bill. `get_disclosure` gives the service facts behind `present_disclosure`.